**Q: Slightly nervous question: if I hook Claude up to DV360 with the Markifact plugin, could it go and change my budgets without asking me first?**

Not according to the plugin's listing in the Claude marketplace. The entry for Display & Video 360 by Markifact states, "Every change waits for your approval." The word "every" covers the full range of changes that the listing describes in Display & Video 360 (DV360). That includes building campaigns, insertion orders and line items, as well as managing budgets, pacing, targeting, channels and keyword lists. A budget edit is one of those changes, so by the listing's account it is held until you approve it.